**What does it take to make my own Claude Code output style?**

*None of the built-in styles is quite what I want. Do I need to code something, and how does mine get its name?*

A custom output style is just a Markdown file. Frontmatter, the metadata between `---` markers, goes at the top, and your instructions for Claude follow it. Claude Code uses the file name as the style name unless you set `name` in the frontmatter, as in `name: Diagrams first`. If you'd rather not write the file from scratch, the VS Code extension can create it from its **Output styles** menu, which requires Claude Code v2.1.261 or later.